The network team at a solar-panel installer has one rule for its new gateway: the Claude API key must arrive in a header called `X-Api-Key`. The developer of the company's quoting tool uses the `ant` CLI, which sends the key in the `Authorization` header.

The fix has two parts. Add an `X-Api-Key: <key>` line to `ANTHROPIC_CUSTOM_HEADERS`, the environment variable that adds headers to the CLI's requests (it needs the latest version of `ant`). Also unset `ANTHROPIC_API_KEY` and `ANTHROPIC_AUTH_TOKEN`, so that the CLI doesn't send `Authorization` as well.

```bash
unset ANTHROPIC_API_KEY ANTHROPIC_AUTH_TOKEN
ANTHROPIC_CUSTOM_HEADERS="X-Api-Key: <key>" ant models list
```

Named profiles change this. A command run with `--profile` ignores the `X-Api-Key` line unless you pipe a key or token to the command. The variable has no effect on Claude Models on Google Cloud (Anthropic managed).